**`requiredMaximumVersion` and the Claude desktop app**

`requiredMaximumVersion`, the managed setting for the newest Claude Code version allowed to start, can collide with desktop app updates. The Claude desktop app has its own copy of Claude Code, and after an app update that copy can be newer than the ceiling. Local sessions in the Code tab then don't start. On macOS and Windows, turning off the desktop app's auto-updates keeps the copy from changing. The exception is an install that came from the Microsoft Store, which the Store still updates.